Devi edits a travel blog and has four nagging questions. Are chatbots sending her readers? Why did visits fall in the spring? Are her pages slow? Who links to her, and where does she rank? Basic visitor counts answer none of them.

The listing for Windsor.ai for Web Analytics, a plugin in the Claude marketplace, names each of these as something the plugin reports on. In addition to its Google Analytics 4 and Google Search Console reporting, it covers AI assistant referral traffic (visits referred by AI assistants), traffic drops, Core Web Vitals (measures of page performance), and keyword rankings and backlinks (links from other sites). Devi's four questions map onto those four areas in order, so she can raise every one of them in Claude through Windsor.ai.